While wiring Claude into a live auction site, a developer picks the Python SDK's async client to match the rest of the backend. She has copied a bid-lookup function from a synchronous example and suspects it needs adjusting.

It needs two edits. The tool runner, a beta feature of Anthropic's SDKs that runs tools when Claude calls them, defines synchronous Python tools with the `@beta_tool` decorator. With the async client, that decorator is replaced by `@beta_async_tool`, and the function is declared with `async def`:

```python
@beta_async_tool
async def highest_bid(lot_id: str) -> str:
    """Get the highest bid on an auction lot.

    Args:
        lot_id: Identifier of the lot
    """
    return str(250)
```

The bid amount is a number, so the function converts it with `str` before returning it. Tool runner tools must encode numbers and JSON objects as strings.